**Q: I've already shipped an MCP App. What changed on Claude's side in November 2026, and can I build on it yet?**

MCP Apps is the open extension to the Model Context Protocol that lets an MCP server bring its own interface into AI applications. Before November 10, 2026, MCP Apps in Claude mainly appeared as interactive views in the conversation. With that day's update, Claude supports more of the extension, such as app tools, along with embedded sites, so a developer's full app can run inside Claude. Anthropic released support for these capabilities in public preview for developers and said that developers could start building with them that day.